**I've been reading through the autonomous coding agent example in Anthropic's quickstarts. What license does its README say it's under?**

The README of the Autonomous Coding Agent Demo gives its license as "Internal Anthropic use." Those three words are the whole content of its License heading, which names no other license and adds no further terms.

The demo is the `autonomous-coding` quickstart in Anthropic's anthropics/claude-quickstarts repository on GitHub. It is a minimal harness that demonstrates long-running autonomous coding with the Claude Agent SDK, using an initializer agent and a coding agent that can build complete applications over multiple sessions. The license statement appears at the end of that demo's own file, `autonomous-coding/README.md`.